**A 503 arrived with `x-should-retry: false`. Which signal wins?**

*I thought 503 always meant try again later.*

The header wins, so do not retry that one. On the Claude Compliance API, 502, 503, 504 and 529 are transient errors that you retry with exponential backoff, except when the `x-should-retry` response header is `false`. The same header matters for 500 Internal Server Error, where you check it before making any retry.

Three cases are also exceptions to the backoff rule for 502, 503, 504 and 529: local sessions (those that run on users' machines) being temporarily unavailable, a delete that was not run, and Security posture errors. Keep those out of a generic backoff loop and handle them separately.